Control over the data that Users submit in a Claude for Work account (Team or Enterprise plan) rests with the customer organization that created the account. If a company opens a Team plan account and its members hold conversations with Claude, the company maintains control over that submitted data, while Anthropic handles it on the company's behalf. Anthropic's Commercial Terms of Service name the customer's position in this arrangement: the customer is the "Controller" of its Users' data.